**Questions and answers: data-analysis agents and Anthropic's May 2025 API features**

*What kinds of work is the code execution tool meant for?*
The code execution tool on the Anthropic API runs Python in a sandbox, and Anthropic lists five key uses for it. These are statistical analysis (regression analysis, hypothesis testing and predictive modeling), business intelligence (automated reports, sales analysis and dashboards), financial modeling (projections, portfolio analysis and financial metrics), scientific computing (simulations and experimental data), and document processing (extracting and transforming data across formats).

*Does a dataset have to be sent again for every session?*
Anthropic said on May 22, 2025 that the Files API, which stores uploaded documents for repeated reference, would integrate with the code execution tool. Under that integration a developer could upload a dataset once and have Claude analyze it over multiple sessions with no re-upload. Claude would access and process the uploaded files during code execution, and its response could include files such as charts and graphs.

*Which models did Anthropic name with these features?*
The announcement named Claude Opus 4 and Sonnet 4. Anthropic said that these models, combined with the code execution tool, the MCP (Model Context Protocol) connector, the Files API and extended prompt caching, let developers build agents without custom infrastructure. Those agents can execute code for data analysis, connect to external systems through MCP servers, store and access files across sessions, and maintain context for up to 60 minutes.

*Were web search and citations part of the same release?*
No. Both already existed on the Anthropic API, and the four new beta capabilities joined them as part of a toolkit for building AI agents.